**Q: How should I lay out Terraform for Claude Tag in Slack alongside my other Anthropic provider blocks?**

The `anthropic_beta_claude_tag_*` resources call a beta API and manage Claude Tag in Slack for a Claude Enterprise organization. They take an Enterprise Admin API key, so give them their own configuration or their own provider block, pinned to the Claude Enterprise organization.

If they share a configuration with other provider blocks, set `profile` in each of those other blocks. Without it, a block can pick up the Enterprise Admin API key from `ANTHROPIC_API_KEY`.

```hcl
provider "anthropic" {
  organization_id = "00000000-0000-0000-0000-000000000000"
  profile         = "my-profile"
}
```

A `profile` in the block ranks first in the credential lookup, ahead of that environment variable.